**Q: Our security group is plugging its own authorization service into self-hosted Claude Managed Agents in place of the built-in roles. That only touches permissions, so the timed agent jobs we already have are safe, right?**

They aren't. When your own authorization service replaces the built-in roles, scheduled deployments (the feature that starts an agent session at set times) become unavailable. The ones that already exist stop running, and no alert tells you that they stopped.

Move the timing outside the server. Have a scheduler such as cron start each session that a scheduled deployment used to start. Take stock of your existing scheduled deployments before the switch so that every recurring job gets an equivalent entry in the external scheduler.